**Removing `replacesBuiltinTools` doesn't end fetching**

`replacesBuiltinTools` routes Web Fetch through your own MCP server in Claude Desktop on third-party (3P), but deleting only that key is not enough to stop fetches. Claude can still call your fetch tool like any other MCP tool. To turn Web Fetch off, list `"WebFetch"` in `disabledBuiltinTools`, and also either remove the server's entry from `managedMcpServers` or set your tool to `"blocked"` in the entry's `toolPolicy`.